Order of precedence is the rule Claude Tag applies when more than one credential matches a request from Claude: the credential that comes first gets sent. Among credentials at the same level, you have no way to choose. Such overlaps can exist because the Claude Tag API (beta, Claude Enterprise organizations only) accepts any overlap that doesn't return `409`. It also accepts an allow entry matching the same requests as a credential, but avoid adding one, since the request can lose its credential in some channels.